**`previous_seat_tier` and `current_seat_tier`**

`previous_seat_tier` and `current_seat_tier` are optional, nullable string fields on the `claude_user_seat_tier_updated` activity, which the Claude Compliance API returns from `GET /v1/compliance/activities` when an organization member's seat tier changes. `previous_seat_tier` gives the tier before the change, and `current_seat_tier` gives the tier after it. Null has a different meaning in each field. A null `previous_seat_tier` means that the member had no seat assigned beforehand. A null `current_seat_tier` means that the seat was removed.